**Same nesting in Python and C# when adding a timer to one call?**

*Both of our Anthropic clients have a logging middleware. For a single request I also want timing. Can I count on identical ordering in the two languages?*

You can get identical ordering, but C# leaves it to you. Python follows the rule shared by every SDK except C#: middleware added for one request goes after the client's middleware, which therefore wraps it.

```python
message = client.with_middleware(timing_middleware).messages.create(
    model="claude-opus-5-6",
    max_tokens=1024,
    messages=[{"role": "user", "content": "Hello, Claude"}],
)
```

Logging wraps timing here. `with_middleware()` returns a copy that shares the client's HTTP client, so don't close the copy. In the C# SDK, you set a whole new list of handlers for the request, and they run in list order. List logging, then timing, to match Python.